A travel-budget calculator converts euros and yen in the same question, so Claude calls the exchange-rate function twice in one reply. The developer has been pairing answers with requests by function name, which cannot tell these two calls apart.

Each request in the reply is a `BetaToolUseBlock`, and the Anthropic Java SDK exposes its identifier through `id()`. Passing that value to `toolUseId()` on `BetaToolResultBlockParam.builder()` ties a result to the call that asked for it. The finished block is then wrapped with `BetaContentBlockParam.ofToolResult(...)` so that it can go into a user message:

```java
BetaContentBlockParam result = BetaContentBlockParam.ofToolResult(
    BetaToolResultBlockParam.builder()
        .toolUseId(toolUseBlock.id())
        .contentAsJson(rate)
        .build());
```

`rate` stands for the object that the app's lookup produced. Both types belong to `com.anthropic.models.beta.messages`. The euro result and the yen result each carry the ID of their own call.